**Q: I'm new to this and don't write JavaScript. Is there a way to give the Code tab in Claude Desktop a warmer look?**

Yes, Claude can write a mod, a small Claude Code plugin, that changes the colors for you. You need Claude Code v2.1.324 or later in the Code tab.

1. Start a local session in the Code tab and describe the colors, for example: `make a mod that makes the app cream in light mode and dark brown in dark mode`. Claude writes the files.
2. Answer the questions that Claude Code asks about the mod's files and hot reloading.
3. Look at the result. The Code tab changes color when the mod loads.

To adjust a shade, tell Claude what to change. The terminal version of Claude Code keeps its own colors.